Ravi leads a backend team that works on AWS. He wants a coding agent running there, one that follows his team's house rules and repeats their routine chores, and he can spare less than an hour to learn how.

The Code with Claude session on Claude on AWS is described as 45 minutes long and names three things attendees do. First, they stand up Claude Code in Amazon Bedrock. Second, they teach it their team's conventions with CLAUDE.md. Third, they turn everyday workflows into reusable agent skills.

Those parts line up with Ravi's list. Amazon Bedrock is where Claude Code gets set up, CLAUDE.md carries the house rules, and agent skills are the reusable form of the routine chores. The stated 45 minutes fits inside the time he has.